**Create app integration**, on the Claude Console's App integrations page (`platform.claude.com/keys/app-integrations`), registers an iOS or macOS app for App Attest authentication to the Claude API. The form asks for a name, the workspace to bill, the Apple Developer Team ID and at least one bundle ID, with a maximum of 32. The workspace choice is fixed: an integration belongs to a single workspace, which can't be changed afterward. App Attest also doesn't work in a workspace where Anthropic Human Review is turned off.